The sox-testing skill belongs to the finance plugin in Anthropic's knowledge-work-plugins GitHub repository and supports SOX 404 testing of internal controls over financial reporting. Step 5 of its workflow, titled Provide Common Control Templates, tells Claude to supply pre-built test step templates chosen according to the control area under test. Four areas have templates written out in the skill: Revenue Recognition, Procure to Pay, Financial Close and ITGC, which stands for IT general controls. The skill does not provide audit or legal advice, and its workpapers should be reviewed by qualified financial professionals before use in audit documentation.